Choosing how an integration receives updates need not come down to webhooks alone or polling alone, since hybrid strategies combine the two methods. A recommendation that fits a project's requirements can come from analyzing the particular use case together with the API's constraints. In "How to integrate APIs seamlessly," published on October 27, 2025, Anthropic says Claude can carry out that analysis and recommend an approach, hybrids included.